**What goes in the `anthropic-beta` header for a Bundle Target**

Three things contribute to the `anthropic-beta` header when the Anthropic Terraform provider manages a Bundle's attachment to a Slack channel or workspace. One value, `experimental-claude-tag-2026-10-21`, is always sent. The `betas` set on the provider itself are included as well. Any further values come from an optional list of strings set on the individual resource. That list is the `betas` argument, typed List of String, of `anthropic_beta_claude_tag_bundle_target`.